Extremely long prompts make Claude less effective. When a prompt contains too much information to sift through, performance degrades, so placing an entire large document into one prompt has a quality cost even apart from whether the text fits. Retrieval Augmented Generation (RAG) counters this drawback by supplying only the pieces of the document that relate to the question, which gives Claude focused, relevant context to work from.